**Q: We're a small startup, and half of what we know lives in a few people's heads. Can Claude Tag help with that, and does it go out of date like our wiki?**

The Claude Tag guide for startups (November 13, 2026) covers this under a use case it calls "Company brain". It notes that institutional knowledge at startups often lives in people's heads, from product billing codes to where the onboarding docs are hosted. In this setup, teammates ask Claude in Slack. Claude answers with a reference to where the information came from, and it tags the owner when it isn't confident. As for staying current, Claude can record a thread's decision in your docs the same day, and it can flag docs that have gone stale.